A museum's web editor is generating 600 exhibit captions with Claude in one bulk job. She wants every caption written in the voice of a friendly curator, and so far she pastes that instruction at the top of each user message.

A system prompt is the place for it. A system prompt gives Claude context and instructions, such as a particular goal or role. In the Message Batches API (`POST /v1/messages/batches`), it goes in the top-level `system` parameter of each request's `params`, next to `messages`. The parameter is optional and accepts either a string or an array of text blocks (`TextBlockParam`).

```json
"system": "You are a friendly museum curator. Write captions of two sentences.",
"messages": [{"role": "user", "content": "Caption: bronze ship's bell, 1880s"}]
```

Her user messages then need to describe only the object itself.